**Q: Every tutorial I learned from personalizes the system prompt with "user name: Priya". Is that still fine once prompt caching is on?**

With Claude API prompt caching, it hurts. The system prompt sits near the front of the prefix, so a varying name, date or mode there invalidates everything after it. Freeze the system prompt and deliver such values later, in `messages`:

```json
"system": [{"type": "text", "text": "<stable core>", "cache_control": {"type": "ephemeral"}}],
"messages": [
  {"role": "user", "content": "..."},
  {"role": "system", "content": "User name: Priya"}
]
```

The `role: "system"` form needs a supporting model and platform (Claude Opus 5.5 supports it; Claude Sonnet 5 does not) and cannot be `messages[0]`. Where it is unsupported, write the value as text in a user message.